**Anthropic Messages API: statelessness**

The Anthropic Messages API is stateless, meaning it keeps no record of earlier exchanges between one call and the next. To hold a multi-turn conversation with Claude through it, an application has to send the full conversation history with every request. The application is therefore responsible for maintaining that history and including all of it each time it calls the API. A reference answer in the evaluation set of the Claude Cookbook guide on retrieval augmented generation, published July 2, 2024, stated this rule.